Create Service Account Workspace Member, a beta Claude API endpoint, reads the target workspace's ID from the `workspace_id` path parameter in `POST /v1/organizations/workspaces/{workspace_id}/service_accounts`. Its JSON body has two parameters. `service_account_id` is a string holding the tagged ID of the service account to add, and `workspace_role` is the role to assign in that workspace.

```json
{
  "service_account_id": "svac_01SDCCSbTxrXDpWc1phhtcfK",
  "workspace_role": "workspace_admin"
}
```